**Worked example: rejecting an overbroad demand with the ip-legal plugin**

Suppose a company receives a cease-and-desist letter demanding all of its sales, although only one channel touched the sender's right. Counsel runs it through the cease-desist skill from the ip-legal plugin in Anthropic's claude-for-legal GitHub repository:

```
/ip-legal:cease-desist --receive ~/Downloads/incoming-cd-acme.pdf
```

The skill treats this demand as overbroad, meaning it asks for more than the conduct warrants. Overbreadth weakens the sender's leverage and strengthens a §43(a)(1)(B) or unclean-hands counter.

That points toward option C, respond firmly (reject), which the skill reserves for claims that are weak, overbroad or factually wrong. Counsel has to weigh the cost: a rejection locks in a position, and if the claim is in fact colorable, the response becomes an exhibit. Counsel goes ahead and drafts the reply in send mode, reframed as a response:

```
/ip-legal:cease-desist --send
```

Say the configured research tool finds little on an authority the reply needs. Under the "No silent supplement" rule, Claude is instructed to report what turned up and stop, without backfilling from web search or model knowledge unasked. Counsel may broaden the query, try a different tool, accept web search with tags, or leave the placeholder.

Once counsel has engaged with the pre-delivery gate, the skill calls for a plain-text preview in chat, revised until it is ready to commit. A closing note on that preview says the draft is for attorney review and not ready to send, and that a licensed attorney reviews, edits and takes professional responsibility first. The note appears only in chat.

Finally, the `docx` skill writes the letter to `<matter-folder>/cease-desist/<slug>/draft-v<N>.docx`, with the work-product header stripped. At practice level the path is `cease-desist/<slug>/draft-v<N>.docx`.